**Could a staff member show Claude content to a funder or someone else outside our nonprofit? We're on Team.**

Only artifacts, and only if your settings allow it. An artifact is something Claude built in a chat, such as an interactive page or tool, and it is the only thing that people outside a Claude Team or Enterprise organization can see. Owners control outside sharing of artifacts by two routes: email invitation and link. Check the defaults, because they differ by plan. Email invitations are on by default on Team and off by default on Enterprise. On your Team plan, that means email invitations stay available until an Owner changes the setting, so have an Owner review both routes.